**Non-streaming Claude responses and the wait they cause**

A standard, non-streaming request to Claude returns nothing until the whole reply has been generated. In a typical chat application, the server sends the user's message to Claude and holds off on sending anything to the client until the complete response arrives. Generation can take 10-30 seconds. For that entire period the user sees only a loading spinner and gets no feedback that anything is happening, which is a significant user experience problem in chat applications built with Claude.